Before approving Claude's help for staff taking Claude Academy courses, a finance manager at an engineering consultancy wants to know whether a new line will appear on the bill or more seats must be bought.

Claude in Academy, the organization setting on Team and Enterprise plans that enables this help, has no separate charge, and it neither adds nor uses up seats. A question asked in Claude Academy counts toward that user's normal Claude usage, the same as a chat message.

How that reaches the budget depends on the plan. On usage-based Enterprise plans, questions are billed as usage, the same as chat. On Team and seat-based Enterprise plans, the existing monthly spend limits apply if the organization has usage credits turned on. Her consultancy is on Team with usage credits on, so its current limits cover these questions.